**Questions owners ask about sharing Claude artifacts**

Artifacts are pages Claude builds beside a conversation, each with its own link. Some keep saved entries, which is the information people enter into them, on paid plans.

*Will my teammates read the chat in which I built it?*
They won't. Sharing shows people the artifact along with its comments, while your conversation with Claude stays out of their view.

*I shared with my whole organization but sent the link to only three people. Are they the only ones who can open it?*
No. On Team and Enterprise plans, sharing with everyone in the organization means anyone there is able to open the artifact, whether or not you sent them the link. Check what it contains beforehand, saved entries included. If three people are the intended audience, share it with only those three.

*If I stop sharing, does everyone lose what was in it?*
Not necessarily. People in your organization who can open the artifact can usually duplicate it. A duplicate holds whichever saved entries that person could see when they made it, and it remains theirs after you stop sharing.

*I published a link to an artifact from an older chat. Can people still use it?*
Yes. For artifacts made in a chat before September 16, 2026, the artifact still works and its published link still opens. To share or unpublish one of these, follow the instructions in the Help Center.